A 300-token prompt is too short to cache on Claude Opus 5, since the model's minimum cacheable length is 512 tokens. For prompts that meet the minimum, writing one million tokens to the cache costs $6.25 with the 5-minute option or $10 with the 1-hour option, and reading one million cached tokens costs $0.50. These are the prompt caching prices for `claude-opus-5`.